**Decision Guide: Which Part of the "Claude Code for Healthcare" Webinar Fits Your Question?**

"Claude Code for Healthcare: How Physicians Build with AI" is an Anthropic webinar that is available on demand. Its subject is the tools that healthcare workers are building for patient care with Claude Code. The guide below matches common interests to the parts of the program.

**You want to see what doctors have actually made.** The live demos of physician-built solutions cover this. They show what practitioners have built with Claude Code and the problems being solved, which are both clinical and administrative.

**You want to know how safety is handled.** One part of the webinar discusses safety and verification in clinical contexts. Anthropic names three topics for it: auditability, compliance and output traceability. The discussion concerns how physicians are approaching these matters when they build with Claude Code.

**You have technical questions about using the tool in a healthcare setting.** The program includes an open Q&A with Anthropic's Claude Code team, devoted to applying Claude Code in healthcare environments.

**You are interested in an emergency physician's experience.** Graham Walker, MD, is a featured speaker. He is an emergency medicine physician who co-founded MDCalc and Offcall, and the webinar presents him as a doctor who builds clinical applications with Claude Code.